# Code review: a local cURL script for the Claude Messages API

**Context.** The author signed in on a laptop with `ant auth login` (`ant` is the Claude API's command-line tool), has no API key, and submitted this:

```bash
curl https://api.anthropic.com/v1/messages \
  -H "content-type: application/json" \
  -H "x-api-key: $ANTHROPIC_API_KEY" \
  -H "anthropic-version: 2026-10-21" \
  -d '{"model": "claude-opus-5-6", "max_tokens": 1000, "messages": [{"role": "user", "content": "Hello"}]}'
```

**Comment 1.** The request is well formed for API key authentication. It posts to the right URL, sends the three headers, and has `model`, `max_tokens` and `messages` in the body. You never set `ANTHROPIC_API_KEY`, though, so the key header has nothing to carry.

**Comment 2.** Swap that one line for the access token from your CLI sign-in, sent as a bearer token. Leave the content type, the version header and the body alone:

```bash
curl https://api.anthropic.com/v1/messages \
  -H "content-type: application/json" \
  -H "Authorization: Bearer $(ant auth print-credentials --access-token)" \
  -H "anthropic-version: 2026-10-21" \
  -d '{"model": "claude-opus-5-6", "max_tokens": 1000, "messages": [{"role": "user", "content": "Hello"}]}'
```

**Comment 3.** Since `ant` is already installed, it can send this request itself and print the JSON response. Its `--message` argument accepts the keys and the role value without quotes:

```bash
ant messages create \
  --model claude-opus-5-6 \
  --max-tokens 1000 \
  --message '{role: user, content: "Hello"}'
```

**Comment 4.** Your pull request notes say the next step is to print `content` as the answer. That field is an array of blocks in the response and not a string. Take the reply from the block shaped like `{"type": "text", "text": "..."}`.